**Q: I'm benchmarking fast mode on the Claude API and planned to record one "latency" number per request. Is that enough? I also need to estimate cost.**

Record two numbers: output tokens per second and time to first token. Fast mode's documentation separates these measures when it describes what fast mode speeds up, so a single latency figure would blur the result. For the cost estimate, look at fast mode's pricing and at which tokens that pricing applies to. If your requests use prompt caching, read how fast mode interacts with caching as well. A fallback pattern is also documented and is worth reviewing before production. These topics are all at `https://platform.claude.com/docs/en/build-with-claude/fast-mode.md`.